`IZoomVideoSDKShareHelper` handles sharing in the Zoom Video SDK for Linux and is returned by `getShareHelper()` on the SDK object, written `video_sdk_obj` below. Four of its methods appear in the Zoom plugin's Linux guide in anthropics/knowledge-work-plugins: one starts a share, one starts sharing an external source passed as `shareSource`, one stops the share, and `isSharingOut()` returns a bool.

```cpp
IZoomVideoSDKShareHelper* share = video_sdk_obj->getShareHelper();
share->startShare();
share->startSharingExternalSource(shareSource);
share->stopShare();
bool isSharing = share->isSharingOut();
```